**A Team admin's earlier opt-out doesn't survive Claude Science Set up**

A Team admin who disabled "Allow members to access Claude Science work previously saved on their computer" in the standalone app keeps that choice only until their first pass through Claude Science **Set up** in Claude, where the matching option begins switched on. Teams that never disabled it have the option on from the start. This holds for Team organizations without HIPAA or FERPA compliance, customer-managed encryption keys (CMEK), zero data retention for Claude Code, or an unsupported data and compliance configuration. The option to switch off during **Set up** is **Allow members to add previous Claude Science app work**.